Designs and slide decks move to an Enterprise Admin Console organization only when the device runs Claude Desktop 7.37095.0 or later. Other items need just 5.11492.0 or later: projects, which keep their folders, descriptions, and sidebar pins; live artifacts, meaning interactive pages, along with earlier versions; and sessions that came from a folder or a Claude Desktop export. When a user chose **Import as my own** for an export, its projects and scheduled tasks move too. All of this depends on automatic import being on.